While writing onboarding notes for a pet-adoption site, a developer labels bucket activity as "performed by the vendor's account" and plans to grant that account Amazon S3 permissions directly.

The notes need correcting. Customer-owned storage in Enterprise Frontier Safeguards (beta) keeps a workspace's Sealed Safety Data in a bucket in your own cloud account. On Amazon S3, IAM roles in Anthropic's AWS account make two calls, `sts:AssumeRole` and `sts:SetSourceIdentity`. Those calls go only to the roles of this setup, in the AWS account that holds the bucket, and the setup files allow Anthropic's callers nothing else.

From that point, Anthropic's work in Amazon S3 and AWS KMS runs as the setup's roles, which are principals in the site's own AWS account. The notes should name those roles as the identities that do the work.